**Q: We're planning a rollout on Claude Platform. Must customer-managed keys be in place first, before Access Transparency?**

There is no such dependency. Access Transparency, which records human access to your covered content by Anthropic personnel as events in the Compliance API Activity Feed, does not require customer-managed encryption keys (CMEK). An eligible organization can request it through its Anthropic account representative without attaching a key. The link runs in the other direction: attaching a customer-managed key can turn Access Transparency on. Account for that when you schedule the CMEK step, since Access Transparency can't be turned off in the Claude Console or through the API. Eligibility questions go to your contract terms or your account representative.